Each person who talks to an enterprise chatbot types something different, while the rest of the role prompt sent to Claude can be written once. A template handles this by leaving a slot for the end user's words in the user turn, with `<user_query>` before it and `</user_query>` after it. In the AcmeBot role prompting example from Anthropic, that slot is the placeholder `{{USER_QUERY}}`.